**Q: One of my custom Agent SDK tools is in `allowedTools`, but I want my own code to decide on its calls. Another I want blocked outright. Is there a per-tool switch?**

Yes, the `permission_policy` field in the Claude Agent SDK. It is TypeScript-only and requires Agent SDK v0.3.301 or later.

- `always_ask` makes `allowedTools` stop approving that tool's calls, so they can reach `canUseTool`, the approval callback you supply in the query options.
- `always_deny` blocks Claude's calls to the tool.

Add an entry such as `{ name: "get_temperature", permission_policy: "always_ask" as const }` to a `tools` array on the config object that `createSdkMcpServer()` returns.

In `auto` or `plan` permission mode, the auto mode classifier can still approve some `always_ask` calls in place of your callback. Prevent that by explicitly setting `destructiveHint: true` in the tool's annotations.